**Making missing input recoverable for MCP clients**

An error code can leave a client without enough information to fix its request in some scenarios. A repeated request for the needed data always gives the client a way forward. For that reason the authors of Multi Round-Trip Requests, Model Context Protocol SEP-2322 (created 2026-02-03), rejected a dedicated application-level error code for incomplete answers. They relied on the existing mechanism for asking for more input, `InputRequiredResult`. The proposal is Final and stands as a historical record of that decision.